**Questions and answers: the `outputStyle` setting in Claude Code**

*What does the key select?*
It picks an output style by name. An output style is a saved set of instructions that changes the role Claude takes, the tone it uses, and the format of its output.

*Which names can it hold?*
The value is a string naming either a built-in style or a custom one that you wrote yourself. Explanatory and Learning are examples of built-in styles.

*What happens if I never set it?*
The key is unset by default, and Claude Code then uses the default style.

*Where do I put it?*
Any settings file works: `~/.claude/settings.json` for your user, `.claude/settings.json` for a project, `.claude/settings.local.json` for local settings, or the managed settings that your organization deploys.

*How do I get teaching notes while Claude works?*
Select the built-in Explanatory style, which adds educational insights between tasks:

```json
{
  "outputStyle": "Explanatory"
}
```

*Must I restart Claude Code after changing the key?*
No. When the value changes during a session, Claude adopts the new style beginning with the next message you send. Suppose you start a session in the default style, decide that you want more explanation, and save the JSON above. Your following message is answered in the Explanatory style.

*Can I use it to change how hard the model thinks?*
Effort is a different setting. Claude Code keeps per-model effort levels in `modelSettings`, whereas `outputStyle` governs role, tone, and format.